Your handler may meet a field that it has never seen while converting an Anthropic Compliance API Security posture activity to the Open Cybersecurity Schema Framework (OCSF) 1.6.0, or a field that is `null` or missing. For `null` and missing fields, omit the OCSF attribute. An unrecognized field is treated like any other field lacking an OCSF counterpart: keep it, under the name it has in the Activity Feed, inside the event's `unmapped` object.